**Q: I was looking for a username or email on my Bedrock Managed Agents session to see who created it. How are identities shown there?**

The example session expresses them through AWS IAM (Identity and Access Management) roles, with no username or email field. The sample response from the beta Amazon Bedrock Archive Session endpoint has two identity fields:

```json
"created_by": {
  "arn": "arn:aws:iam::111122223333:role/ExampleRole",
  "role_id": "AROAEXAMPLEID",
  "type": "role_actor"
},
"execution_identity": {
  "role_arn": "arn:aws:iam::111122223333:role/ExampleRole",
  "type": "aws_role"
}
```

For the creator, look at `created_by`, which has type `role_actor` along with an `arn` (Amazon Resource Name) and a `role_id`. The separate `execution_identity` field has type `aws_role` and a `role_arn`. Mind the key names: it is `arn` in the first object and `role_arn` in the second.